Ingrid produces online cooking classes and is writing a brief for a contractor. Her Windows app has to pull the unprocessed picture and sound out of a call, feed a prepared clip in as if it came from a camera, save each class and broadcast it live. She wants to know whether Zoom's toolkit claims to do all that.

The `video-sdk/windows` skill, part of the partner-built Zoom plugin in Anthropic's knowledge-work-plugins repository, lists matching features for the Zoom Video SDK for Windows. Raw audio/video capture covers the unprocessed picture and sound, and the skill names PCM and YUV I420 as the formats. Raw media injection, described as virtual audio/video, covers feeding in her clip. Cloud recording and live streaming cover saving and broadcasting. Full video session control is on the list too.

For the details, her contractor can open the skill's API reference at `references/windows-reference.md`.